The tax-season-organizer skill, in Anthropic's small-business plugin, tells Claude which columns to look for when it reads uploaded CSVs. The skill notes that names vary by export.

- P&L (profit and loss report): `Description`, `Amount`, `Type` (Income / Expense)
- PayPal: `Name`, `Type`, `Amount`, `Date`, `Transaction ID`
- Stripe: `Description`, `Amount`, `Created date`, `Status`

`Amount` is the one column that appears in all three lists.